**Worked example: one task from creation to deletion in the Zoom Tasks API**

This walkthrough follows a single task through the Zoom Tasks API, using the endpoints listed in the Tasks reference of the partner-built Zoom plugin in Anthropic's knowledge-work-plugins repository. Each URL joins the base URL, `https://api.zoom.us/v2`, to a listed path. Request bodies are omitted; the API's canonical OpenAPI JSON is published at https://developers.zoom.us/api-hub/tasks/methods/endpoints.json. The names in parentheses are operation IDs, the identifiers that the OpenAPI document gives to each operation.

First, create the task (`createTask`), then list tasks (`getMyTasks`). Both calls use the same path and differ only in method.

```
POST https://api.zoom.us/v2/tasks/items
GET  https://api.zoom.us/v2/tasks/items
```

Next, add assignees (`addTasksAssignees`) and read them back (`GetAssigneesOfATask`). The `{taskId}` placeholder stands for the task's identifier.

```
POST https://api.zoom.us/v2/tasks/items/{taskId}/assignees
GET  https://api.zoom.us/v2/tasks/items/{taskId}/assignees
```

To take one person off the task, call `removeTaskAssignee`, which names that person through `{userId}` in the path.

```
DELETE https://api.zoom.us/v2/tasks/items/{taskId}/assignees/{userId}
```

Three operations act on the task itself, all at one path. GET fetches its details (`getTaskDetail`), PATCH updates its fields (`updateTask`), and DELETE removes the task (`deleteTask`).

```
GET    https://api.zoom.us/v2/tasks/items/{taskId}
PATCH  https://api.zoom.us/v2/tasks/items/{taskId}
DELETE https://api.zoom.us/v2/tasks/items/{taskId}
```

The two DELETE calls have very different effects. The one ending in `/assignees/{userId}` removes an assignee, while the one ending at `{taskId}` deletes the whole task.